**Keeping an unmatched injected command from aborting a Claude Code skill**

Outside auto mode, every shell command that a Claude Code skill embeds as `` !`<command>` `` needs an allow result from its permission check, or the invocation is aborted. A command such as `gh pr diff` that matches no rule can be approved in advance from the skill's frontmatter. The approval doesn't override deny rules or ask rules, and it has no effect when only managed permission rules apply, a case visible in `/status` under `allowed-tools ignored this session`. The field that grants it is `allowed-tools`:

```yaml
allowed-tools: Bash(gh *)
```